While writing tests for a Model Context Protocol (MCP) proposal, Lena keeps a private spreadsheet of which rule each test covers and which rules can't be tested.

SEP-2484 (created 2026-03-27) defines a structured traceability file for this job. Named `sep-NNNN.yaml`, it accompanies the conformance scenario in the conformance repository and maps each MUST/MUST NOT and SHOULD/SHOULD NOT of the SEP, MCP's term for a proposal, either to a check or to a documented exclusion:

```yaml
sep: 1234
spec_url: https://modelcontextprotocol.io/specification/draft/section#anchor
requirements:
  - check: sep-1234-foo-present
    text: "MUST include `foo` in the response"
  - text: "MUST be rendered in a monospace font"
    excluded: "Client rendering; not observable at the protocol level"
```

The first row names the check that exercises the requirement, and the second explains why there is none. Lena can't silently omit an untestable SHOULD; it needs a row with its reason. MAY requirements need no rows.